A healthcare analyst has finished the body of a long first report on a company and still holds extra material: the spreadsheet model, longer executive biographies, product specifics and a list of where the industry figures came from. Anthropic's initiating-coverage report template (equity-research plugin, anthropics/financial-services repository) places this at the back, under "Appendices & Disclosures" on pages 35 and beyond, in four appendices.

Appendix A, Detailed Financial Model, is a reference to the Excel model. Appendix B, Management Bios, holds extended bios if they are not included in the main text. Appendix C, Product Detail, carries additional product information if needed. Appendix D, Industry Data Sources, lists the sources used for the industry analysis. If his biographies already appear in full earlier in the report, Appendix B's condition no longer applies. The required disclosures follow the four appendices.